Owen, a lab manager, has used Claude in a Slack DM and in his research group's public channel. In the channel Claude used a tool and colleagues chimed in, while the DM felt quite different. He asks whether these are two versions of Claude and which is the better one.

There is only one. In Claude Tag, where Claude is a member of the team's Slack workspace, Claude is identical in DMs, public channels and private channels. Three things vary with the place: who can join the work, what Claude can reach, and where Claude keeps what it learns. A DM is between Owen and Claude, a public channel is open to anyone on the team, and a private channel serves a specific group. Owen should pick the place by those three differences.